Before members of a Claude Team or Enterprise organization can use a remote Model Context Protocol (MCP) server, an Owner or Primary Owner has to register its address. The URL must match the provider's documentation exactly, path included, as in `https://example.com/mcp`. Claude then supplies a name, which deserves a check because it is the label members will find in the connectors list. The form for adding this custom connector opens from Organization settings > Connectors: click "Add," hover over "Custom," and pick "Web."